**Test Plan for a Python Client That Uses Claude Managed Agents Live Previews**

The client under test opts in to live previews, the incremental text that the Claude Managed Agents beta streams ahead of a buffered `agent.message`:

```python
stream = client.beta.sessions.events.stream(
    session_id=session.id,
    event_deltas=["agent.message"],
)
```

**Test 1: prefix check.** Concatenate the text of each `event_delta` in arrival order, keyed by `(event_id, index)`. Assert that `content[index].text` in the buffered message starts with that string. An equality assertion would be wrong, because deltas may be shed under load and the guarantee covers a prefix only.

**Test 2: late connection.** Open a stream after a model request has started. Expect no deltas for that in-flight event, and confirm that the interface renders the buffered message without them.

**Test 3: dropped connection.** Close the stream mid-reply and reconnect. Deltas go only to the connection that opted in, and only while it is open, so expect no replay. Run this against the session-level stream and against a thread stream, since the rule is the same for both.

**Test 4: gap recovery.** After the drop, reopen the stream first, then fetch history and dedupe by event ID:

```python
history = client.beta.sessions.events.list(session_id=session.id)
```

Assert that buffered events emitted during the gap are recovered. Make no assertion about missed deltas, which cannot be re-requested.

**Test 5: invalid opt-in.** Pass a value other than `agent.message` or `agent.thinking`, then pass more than 100 values. Each request should fail with a 400 that names `event_deltas`.